Marcus maintains internal tooling and is writing a wiki page about Claude Code for his team. The draft says that nothing is kept anywhere, because the company's Claude for Enterprise organization arranged that Anthropic does not store prompts and replies. The team has also connected its issue tracker through an MCP server, one kind of external integration.

The draft overstates Zero Data Retention (ZDR), which covers Claude Code inference, except where storage is needed to comply with law or combat misuse. User and seat management is outside it: administrative data such as account emails and seat assignments is retained under standard policies. Data processed by third-party tools, MCP servers or other external integrations is not covered by ZDR either.

Marcus should add both exceptions to the wiki page and independently review the data handling practices of the issue tracker's MCP server and every other connected service.